Entity definitions and relationships go in `entities.md`, KPI calculations go in `metrics.md`, each data domain gets its own file inside `tables/`, and an optional `dashboards.json` catalogs existing dashboards. All of these sit in a `references/` folder next to SKILL.md, inside a directory named `[company]-data-analyst/`. That layout is what Bootstrap Mode of the data-context-extractor skill, from Anthropic's anthropics/knowledge-work-plugins repository, has Claude produce.